Before automation can manage a Claude organization's federation issuers and workspace-scoped rules, it needs a federation rule with the OAuth scope `org:admin` and an admin service account as that rule's target. A Claude Console wizard handles both: once the scope is chosen under **Advanced rule options**, it either makes a new service account with the Admin organization role or has you select an existing admin one. Keep the rule narrow, so that exactly one workload identity matches. The wizard starts from **Connect workload** on the Workload identity page (`platform.claude.com/keys/workload-identity`).